How can a Claude Agent SDK application put Claude's questions in front of a person in a browser? One working example takes them from the SDK's `canUseTool` callback and makes the round trip to the browser over a WebSocket connection, while plan mode steers Claude to ask for clarification before acting. That example is AskUserQuestion Previews, Anthropic's branding assistant demo in `anthropics/claude-agent-sdk-demos`. It is local-development sample code, not meant for production or large-scale use.